The Zoho Analytics MCP Server (Beta) is a middleware solution, according to the Zoho Analytics plugin listing in the Claude marketplace. MCP in its name stands for Model Context Protocol. As middleware, the server sits between two sides: the listing says that it bridges the connection between AI agents and Zoho Analytics and provides data analysis capabilities through a unified interface.